**Q: We reach Claude through cloud providers instead of calling Anthropic directly. Can we still get the discount for retrying a refused request on another model?**

That discount is called fallback credit: a retry that sends the refusal's credit token is billed at cache read prices. It is not limited to the Claude API. You can use it on these platforms, with beta status on every one:

- Claude API
- Amazon Bedrock, including bedrock-runtime
- Claude Platform on AWS
- Claude Models on Google Cloud (Anthropic managed)
- Claude Models on Google Cloud (Google managed)
- Microsoft Foundry

The feature's beta header is `fallback-credit-2026-07-01`. One platform detail matters when you send the retry: on Amazon Bedrock and the Google managed offering, the token is bound to your caller identity.